One setting on an `ant` CLI profile can be rewritten with a single command that takes a key and its new value as arguments. Profiles hold the stored sign-ins of `ant`, the Claude Platform command-line tool. To record workspace `wrkspc_01...` on a profile called `other-ws`, pass `workspace_id` and the ID to `ant profile set`, and name the profile with `--profile`. A token issued earlier keeps its old workspace until the next `ant auth login` under that profile.

```bash
ant profile set workspace_id wrkspc_01... --profile other-ws
```